# Four ways collecting agent output can go wrong, and where Go reports each

Fetching the files of a Claude Managed Agents session (beta) with the Anthropic Go SDK has several failure points, and each one shows up in a different place. In the code, `params` is an `anthropic.BetaFileListParams` value scoped to the session.

```go
files := client.Beta.Files.ListAutoPaging(ctx, params)
for files.Next() {
    f := files.Current()
    if !f.Downloadable {
        continue
    }
    resp, err := client.Files.Download(ctx, f.ID, anthropic.FileDownloadParams{})
    if err != nil {
        panic(err)
    }
    data, err := io.ReadAll(resp.Body)
    resp.Body.Close()
    if err != nil {
        panic(err)
    }
    if err := os.WriteFile(filepath.Join(outDir, f.ID), data, 0o644); err != nil {
        panic(err)
    }
}
if err := files.Err(); err != nil {
    panic(err)
}
```

**The listing fails.** `ListAutoPaging` returns an iterator that pages on its own. `Next()` moves forward and `Current()` yields the file, and a listing error is read from `files.Err()` after the loop. A program that omits this check never sees that error.

**The download is refused.** Enumeration belongs to `client.Beta.Files`, while retrieval belongs to `client.Files`. `Download` answers with a 400 for a file whose `Downloadable` field is false. Testing the field first avoids the request altogether.

**The read fails.** A successful `Download` hands back a response, and the content still has to be read from its `Body`. The order is `io.ReadAll`, then `Close`, then the error check, so the body is closed even when the read went wrong. Bytes are written to disk only afterwards.

**A file is not listed yet.** Output files can need a few seconds to appear once the session goes idle. This case shows up as an absent entry, so the program has to compare the listing with what it expects and list again if something is missing.